Kenji builds a customer onboarding portal on a framework that renders pages on the server before sending them to the browser. He wants to embed Zoom's ready-made video interface on one page and isn't sure where the loading code belongs, or what to do when a user navigates away.

The Zoom plugin's UI Toolkit runbook, part of the anthropics/knowledge-work-plugins repository, covers SSR (server-side rendering) frameworks with two instructions. First, load the Zoom UI Toolkit client-side, meaning in the browser and outside the server render. Second, clean up on unmount, the moment the component holding the video interface is removed from the page. For the cleanup, the runbook elsewhere names `closeSession`/`destroy` as the calls to make on teardown, which avoids stale UI state.